After a brief halt to confirm the right style guide, the progress bar in a cookbook-indexing tool never moves again. Its developer expected the work to pick up by itself. The tool runs on Claude Managed Agents (beta), where the agent started a workflow run, an execution of a dynamic workflow covering hundreds of chapters, and the halt was a `user.interrupt`.

The interrupt ended no run, but the runs might now be waiting to be told to go on. The Resume button should send a `user.message` asking the agent to continue:

```text
The style guide is correct. Continue your runs.
```

If the session is `idle` with `budget_reached`, raise or remove the budget before sending, or the message returns 400. Long delays carry a risk too, since a paused run's lifetime might keep passing and the run can end with `timeout_error`.